**Q: Where can I find Zoom's official code for RTMS? I work mostly in Python, but a teammate uses C++.**

Both of you are covered. The Zoom plugin's `zoom-rtms` skill names five official GitHub repositories for Realtime Media Streams (RTMS):

| Repository | Contents |
|---|---|
| `zoom/rtms` | Main SDK repository |
| `zoom/rtms-samples` | RTMSManager, boilerplates and AI samples |
| `zoom/rtms-quickstart-js` | JavaScript SDK quickstart |
| `zoom/rtms-quickstart-py` | Python SDK quickstart |
| `zoom/rtms-sdk-cpp` | C++ SDK |

You would want `zoom/rtms-quickstart-py`, and your teammate `zoom/rtms-sdk-cpp`. The skill labels its link to the main SDK repository "zoom-rtms", but the address is https://github.com/zoom/rtms.